A technical writer, Femi, keeps short project documents in memory in a Python dictionary and wants Claude to be able to swap one phrase for another in them.

A find-and-replace tool on an MCP server covers this. The `edit_document` tool below is written for version 1 of the MCP Python SDK, where `mcp` is the `FastMCP` server object and `docs` maps document IDs to content strings:

```python
@mcp.tool(
    name="edit_document",
    description="Edit a document by replacing a string in the documents content with a new string."
)
def edit_document(
    doc_id: str = Field(description="Id of the document that will be edited"),
    old_str: str = Field(description="The text to replace. Must match exactly, including whitespace."),
    new_str: str = Field(description="The new text to insert in place of the old text.")
):
    if doc_id not in docs:
        raise ValueError(f"Doc with id {doc_id} not found")

    docs[doc_id] = docs[doc_id].replace(old_str, new_str)
```

All three parameters are strings, each described through pydantic's `Field`. The edit uses Python's built-in `replace()` method, and the description of `old_str` states that the text must match exactly, whitespace included.